**Memory tool: caching classification**

Claude's memory tool is classified on the Claude API as a standard client tool with no special caching interaction. Prompt caching, which lets later requests read an unchanged prefix from cache instead of reprocessing it, therefore needs no memory-specific setup. The general rules still hold. A `cache_control` marker on the last entry of the `tools` array caches the tool definitions up to that point, and modifying tool definitions invalidates the tools, system and messages caches.